**How does Claude's computer use express a shift-click, and can `left_click` arrive without a position?**

Both cases travel in the `BetaComputerLeftClickInput` that your `left_click` method receives in a subclass of `BetaAbstractComputerToolset20260801`, the beta computer toolset class in the Anthropic Python and TypeScript SDKs. A modifier key to hold during the click comes in `input.text`, for example `"shift"`. The position comes in `input.coordinate` as `[x, y]`. It can be absent: `None` in Python, null or undefined in TypeScript. In that case, click wherever the cursor currently sits.

```python
def left_click(
    self, context: BetaToolsetCallContext, input: BetaComputerLeftClickInput
) -> None:
    # coordinate: [x, y], or None for the cursor; text: modifier to hold
    self.display.click(input.coordinate, input.text)
```

`self.display` is your own desktop wrapper, and its `click` has to cope with a missing coordinate.